**Choosing a version that remembers variables**

A pricing analyst's assistant, built by Luis, rebuilds the same Python lookup tables on every request. He declared `code_execution_20250825` months ago and wants to know whether a later version would let values carry over.

Two later versions of the code execution tool in the beta Claude Messages API (`POST /v1/messages`) offer REPL state persistence, meaning that Python interpreter state such as variable bindings survives between requests. Version `code_execution_20260120` adds it to `code_execution_20250825`, and `code_execution_20260521` is also a code execution tool with REPL state persistence. Luis edits `type` in his JSON `tools` entry and leaves the fixed name alone:

```json
{"type": "code_execution_20260120", "name": "code_execution"}
```

or

```json
{"type": "code_execution_20260521", "name": "code_execution"}
```

The persistence has conditions: it applies with programmatic tool calling, across requests that reuse the container.